`{"type": "self_hosted"}` is the entire `config` value for a self-hosted environment in Claude Managed Agents (beta). In a CreateEnvironment request (`POST /v1/environments`), the `config` field looks like this:

```json
"config": {"type": "self_hosted"}
```

The `networking` and `packages` settings do not apply to this environment type, so the object stays bare. Control over `web_search` and `web_fetch` for such an environment comes from the agent toolset.